`collect()` is a helper in the April 2026 Claude Cookbook vulnerability detection notebook that consumes a Python Claude Agent SDK message stream. For each `AssistantMessage` it loops over `msg.content`, prints every `ToolUseBlock` using `block.name` and `block.input`, and appends `block.text` from each non-empty `TextBlock`. A `ResultMessage` with `is_error` set raises `RuntimeError(msg.result)`.

```python
async def collect(stream: AsyncIterator[Message]) -> str:
    final = ""
    async for msg in stream:
        if isinstance(msg, AssistantMessage):
            for block in msg.content:
                if isinstance(block, ToolUseBlock):
                    args = str(block.input)
                    args = args if len(args) <= 120 else args[:120] + "...}"
                    print(f" [tool] {block.name} {args}")
                elif isinstance(block, TextBlock) and block.text.strip():
                    final += block.text
        elif isinstance(msg, ResultMessage) and msg.is_error:
            raise RuntimeError(msg.result)
    return final
```